**One declaration for both shell and file editing**

A developer building a log analysis assistant wants Claude to write a parsing script and then run it. The current design has two home-made tools, one that saves files and another that executes commands on the developer's server.

The code execution tool on the Claude API covers both jobs in a sandboxed container. It is declared once in the request's `tools` list:

```json
{"type": "code_execution_20250825", "name": "code_execution"}
```

Providing it automatically gives Claude a pair of sub-tools:

- `bash_code_execution` runs shell commands.
- `text_editor_code_execution` views, creates, and edits files, which includes writing code.

For the log assistant, Claude writes the Python parser with the file sub-tool and launches it with a Bash command. The API executes those commands server-side, so the developer doesn't run them or send back `tool_result` blocks for them.